Two engineers at a travel startup edited the same itinerary agent one afternoon, and Marco's prompt rewrite replaced Lena's without either noticing. The team now posts "editing the agent" in chat before touching it.

Claude Managed Agents on Amazon Bedrock has a built-in check for this. The beta Update Agent endpoint (`POST /anthropic/v1/agents/{agent_id}`) accepts `version`, the agent's current version number, to prevent concurrent overwrites. Marco takes the number from a create or retrieve response and sends it with his change:

```json
{"system": "You plan multi-city rail itineraries.", "version": 1}
```

If the number does not match the server's current version, the request fails. The value must be at least 1 when specified. A request that omits `version`, or sends it as null, skips the check and applies the update unconditionally.